After an afternoon of corrections, Jonas finally has a prototype from Claude Cowork that he would show a test participant. He fixed component names, swapped in his team's standard fake customers and added the frame page that all their prototypes sit in. He doesn't want to repeat those corrections next week.

The Design plugin's `/design-handoff` skill is a generic starting point, and this is the moment to make it his own. He tells Cowork:

```
Make what we've done in this task so far into a skill, or edit the /design-handoff skill with my feedback.
```

His version can carry the team's component naming, data fixtures, interaction conventions and wrapper page. It takes a few minutes of conversation, and the skill runs with his standards from then on.